A recipe chat app assembles streamed Claude output into a list keyed by block position. After a second model steps in for one that declined, two blocks land in the same slot and a half-written step stays visible.

The app uses server-side fallback, configured with `fallbacks`, together with Resumable Messages (beta, header `resumption-2026-10-08`). In that combination, the refusing model's complete blocks stay in `content`. A block that the refusal cut short does not stay, so the app should remove it from the display.

In a stream, the signal is a block that closes with `incomplete: true`. Leave that block out of the assembled message. The `fallback` block then takes over the same `index`, which explains the collision. The app should drop the incomplete entry and store the `fallback` block in that slot.